**How much memory and CPU should I give each agent when I host the Claude Agent SDK myself?**

*I'm writing my first Kubernetes manifest for an agent built on the Claude Agent SDK and have no idea what numbers to put in. Is there a ballpark?*

A reasonable starting point is 1 GiB of RAM, 5 GiB of disk, and 1 CPU per agent. Those figures describe a freshly started instance, so don't treat them as a ceiling. An agent's memory use climbs as its session gets longer and as it runs more tools, which means an idle container tells you little about what a busy one will need. Size for the session lengths and the number of concurrent sessions you really expect to serve.